The `root-cause-capa` skill of the Claude for Manufacturing plugin starts from an NCR, the nonconformance report that describes a defect. When the NCR's cited requirement is missing, the skill blocks and points back to the `ncr-writeup` skill. A different rule covers a subjective finding, one with no measured characteristic: the SPC (statistical process control) check cannot run, so Claude is told to skip it and explain why. Substituting an impression for the check is not allowed.